**Data loss prevention and Copilot policies don't drive Claude's blocking**

An organization that has Microsoft Purview data loss prevention policies, or policies for Microsoft Copilot, shouldn't expect them to decide which labeled content Claude blocks. The only test is whether an item's label matches the organization's list in Claude. A person who could open a document in Microsoft 365 before its label was listed can go on opening it there. The list-matching feature is called sensitivity label blocking, and Enterprise plans have it in beta.